Noor builds an app in Apple's development tools and keeps a chat window open on a second monitor. When a function misbehaves she copies it across, reads Claude's suggestion, and pastes the fix back. Tidying up an old, tangled file this way takes most of an afternoon.

Claude in Xcode is the developer tool meant for her setup. It works in Xcode, Apple's IDE (integrated development environment, the application where code is written and debugged), and it provides three things: code completion, debugging and refactoring. Completion helps as she writes new code, debugging covers the misbehaving function, and refactoring, which means restructuring existing code, covers the tangled file. If her company is rolling out Claude Enterprise, Claude in Xcode is the name to give the administrator.